**Reserving `@claude review` for Claude Code Review**

A team running the Claude Code GitHub Action in interactive mode, with its default `@claude` trigger, may want `@claude review` to start only Claude Code Review. Two changes to the Action's workflow accomplish this:

1. Choose another phrase and give it to the Action through the `trigger_phrase` input.
2. Swap every `@claude` in the workflow's `if` condition for that phrase.

The second step is what lets the Action start on the new wording.